Readers looking for Anthropic's account of how leading organizations put AI agents to work, and of how Claude Cowork extends the same capabilities to every team, can find it in a guide announced on April 30, 2026. The announcing article, which names Claude Cowork as its associated product, carries the title "Building AI agents for the enterprise."